Dana runs onboarding at a freight company and has sent twelve new dispatch coordinators to Claude Academy (academy.claude.com), Anthropic's learning site. They can open lessons, but nobody finds a way to ask Claude about the material or to turn a dense paragraph into a diagram.

The first thing to check is the organization's "Claude in Academy" setting. It decides whether members can use Academy's Claude-powered features: asking Claude questions about what they're learning, and the lesson tools that turn a passage into a diagram or quiz them on it. When the setting is off, members don't see those features. On Team and Enterprise plans, the Primary owner or an Owner can change it in Admin settings > Claude Academy.

The coordinators don't need to wait. With the setting off, they can still sign in, take courses, and earn badges.